Kling 3 Pro in QuickDesign generates clips of 3 to 15 seconds, and its pricing type is `duration_lookup`, which means each duration has its own discrete cost. The QuickDesign skill for @quickdesign/cli says to check that cost before submitting a job, using the command below with `<n>` replaced by the number of seconds wanted.

```bash
quickdesign cost kling-3-pro -d <n>
```